When only a single review case is wanted, rather than a list of them, the Claude Platform's beta Compliance API offers a request addressed to that case alone. The caller puts the case's ID in place of `{case_id}` in `/v1/compliance/review/cases/{case_id}` and sends a GET. Anthropic's API reference calls this endpoint Get Review Case.